**Getting a PNG on disk ready for Claude in LlamaIndex**

An image saved locally, such as `prometheus_paper_card.png`, is loaded into LlamaIndex image documents before `AnthropicMultiModal` (LlamaIndex's Anthropic multi-modal LLM class) describes it. In the Python code of the March 2024 Claude Cookbook multi-modal example, that step names the file in an `input_files` list and ends with a `load_data()` call:

```python
from llama_index.core import SimpleDirectoryReader
image_documents = SimpleDirectoryReader(input_files=["prometheus_paper_card.png"]).load_data()
```

The loader doing this work is `SimpleDirectoryReader` from `llama_index.core`.